A team piloting Claude in one Slack channel should change a default before launching: left as is, Claude Tag DMs every member to announce that it's available. The announcements aren't billed, but they are best held until the pilot channel runs well and wider adoption is the goal. On Team and Enterprise plans, unless a whole Enterprise Grid was paired, the Launch step of Claude Tag setup controls them with the toggle `Let members know they can now tag Claude`.